**Does the Claude API's plugin list include the ones members keep in their personal marketplaces, or am I wrong to expect that?**

You're right to expect it. List Plugins returns the Plugins created under the organization, and that covers two places: the organization's own plugin marketplaces and the personal plugin marketplaces of its members. Results are ordered newest first.

```
GET /v1/organizations/plugins
```

So a script that reads this list can see Plugins that sit in a member's personal marketplace alongside those in the organization's marketplaces. If you need one specific Plugin and already have its ID, Get Plugin at `GET /v1/organizations/plugins/{plugin_id}` retrieves it directly.